A music teacher who runs a small lesson studio is tired of advice that lists easy chores with no sense of what each is worth. He wants to know where the real money is this week.

The brief from the marketing-monday skill in Anthropic's Small Business plugin ends with exactly three actions, ranked by size of impact rather than by ease. The reasoning is that the owner can judge what is easy, while only the brief can tell him what is big. Each action states what to do, the number from the brief that justifies it, and roughly what it is worth. There is one exception. If the honest answer is that nothing needs to change, Claude is told to say that, because a brief that manufactures three actions every week trains the owner to ignore all of them.